If turning a disabled Claude API key back on returns HTTP 403, the response body can identify the failure more precisely than the status does. With Enable API Key (`POST /v1/organizations/api_keys/{api_key_id}/enable`, part of the beta organization API), the client looks at `error.details.error_code`. The endpoint-specific values that go with a 403 are `sandbox_egress_restricted` and `api_key_requester_unconfirmed`.